**Why does my Claude Code plugin's hook break when the folder name has a space in it?**

Check whether the hook leaves `${CLAUDE_PLUGIN_ROOT}` unquoted. In a shell-form hook, the unquoted variable breaks on plugin paths that contain spaces. Put quotes around it:

```bash
# breaks on plugin paths with spaces
${CLAUDE_PLUGIN_ROOT}/check.sh

# quoted
"${CLAUDE_PLUGIN_ROOT}/check.sh"
```

Claude Code 2.1.281 (September 23, 2026) added a warning for this mistake to `claude plugin validate`, so running that command on 2.1.281 or later catches an unquoted `${CLAUDE_PLUGIN_ROOT}` in a shell-form hook. The same release improved plugin hook-failure errors to name the offending plugin, which tells you which of your installed plugins to inspect when a hook fails.